**Since my "Code Reviewer" agent is about one codebase, the repository URL is part of the agent definition, right? (Claude Managed Agents, curl)**

No. The repository is attached when you create a session, not when you create the agent. `POST /v1/agents` holds the model, system prompt and tools; `POST /v1/sessions` takes a `resources` array, and a `github_repository` entry in that array mounts the repo:

```bash
curl -X POST https://api.anthropic.com/v1/sessions \
  -H "Content-Type: application/json" \
  -H "x-api-key: $ANTHROPIC_API_KEY" \
  -H "anthropic-version: 2026-10-21" \
  -H "anthropic-beta: managed-agents-2026-04-01" \
  -d '{
    "agent": { "type": "agent", "id": "agent_abc123", "version": 1 },
    "environment_id": "env_abc123",
    "async_tools": { "type": "enabled" },
    "resources": [
      {
        "type": "github_repository",
        "url": "https://github.com/owner/repo",
        "mount_path": "/workspace/repo",
        "authorization_token": "ghp_...",
        "checkout": { "type": "branch", "name": "feature-branch" }
      }
    ]
  }'
```

Create the agent first, because a session needs an existing one, then swap in your own agent ID, environment ID, repository URL and GitHub token.